An airline caterer's Go program reports Claude costs for one project, "Menu planning", using an ID saved in a config file long ago. After the team upgraded the project, the figure stopped matching what people were clearly using.

Upgrading a classic project, the kind that bundles chats, creates a project with its own `chan_` ID. The classic project keeps its `claude_proj_` ID, so Claude usage and cost reports (beta, header `analytics-usage-cost-2026-08-24`) can list one project under two IDs. A filter that names only the old ID misses the usage under the new one.

The fix is one entry for each ID in the project filter, `claude_project_ids`, which is `ClaudeProjectIDs` in Go. In a URL, it looks like this:

```
claude_project_ids[]=claude_proj_...&claude_project_ids[]=chan_...
```

A report grouped with `group_by[]=claude_project_id` shows IDs in each row's `ClaudeProjectID` field.